**Fields in a RAG citation object?**

*Defining a database table for citations from the Claude Messages API. My documents go in as `search_result` blocks.*

Plan for seven fields. `type` is always `"search_result_location"` for citations of search results, and the other six are `source`, `title`, `cited_text`, `search_result_index`, `start_block_index` and `end_block_index`:

```json
{
  "type": "search_result_location",
  "cited_text": "Rate Limits: The API allows 1000 requests per hour per key.",
  "source": "https://docs.company.com/api-guide",
  "title": "API Documentation",
  "search_result_index": 0,
  "start_block_index": 1,
  "end_block_index": 2
}
```

The three index fields are integers. `source` and `cited_text` are strings, and `title` is a string or null, so make that column nullable. These objects appear in the `citations` array of response text blocks when the search results have citations enabled, which is not the default.